A museum's exhibit-guide builder uses Skills while Claude produces slide decks in the code execution sandbox. The developer knows how to return to the same sandbox by sending its ID as a plain string, but cannot see where the list of Skills would fit in that request.

Both go in the same parameter. When a manual Claude API loop reuses a code execution container together with Skills, `container` is sent as an object holding the last `container.id` received and the skills list. In Python, with `skills` holding the app's list:

```python
response = client.messages.create(
    model="claude-opus-5-6", max_tokens=16000,
    messages=messages, tools=tools,
    container={"id": container_id, "skills": skills},
)
```

Send the ID on every later request, including resumes after `pause_turn`, and keep it when a response has no `container`. Leaving it out starts a new container, and earlier files are gone.